The meaning of `default_installation_preference` in the Claude Enterprise Plugins API depends on who owns the plugin marketplace. For a marketplace owned by the organization, the field holds the organization-wide installation value for every plugin in it that lacks a setting of its own, and it reads `not_available` if nobody has ever set it. For a member's personal marketplace, the field is `null`.